**A plugin catalog that won't work at the office**

Lena, a mobile developer, uses a community collection of Claude Code plugins at home. When she tries the same collection on her work laptop, Claude Code tells her it is `blocked by enterprise policy`. She starts checking her network and her own config files.

The cause lies elsewhere. The collection is a marketplace, a catalog of plugins that Claude Code fetches from a git repository, a URL, or a local path. The message `blocked by enterprise policy` means a policy setting from her organization stands behind the block. Administrators use managed settings to decide which plugins Claude Code installs and allows on every machine in the organization.

Lena should report the marketplace and the exact message to her administrator. The administrator's job is then to find which policy setting produced the block and decide whether to change it.